For people who want to reach the Epiq Access platform from Claude, the Claude marketplace on claude.com lists a plugin for that purpose. The access that it offers is described in the listing as secure and identity-aware, and it covers information such as projects, workspaces, work requests and support tickets. The plugin is called Epiq Access, the same name as the platform.